# Field reference: `settings.environment_id` in the Claude Tag API

**Availability:** beta, Claude Enterprise organizations only, with the header `anthropic-beta: experimental-claude-tag-2026-10-21`.

The setting names an environment or a runner pool. Three error codes in `error.details.error_code` explain why a value is refused on an update.

## The value names nothing usable

`environment_not_found` arrives with this message:

```text
settings.environment_id: names no environment the organization can use
```

Its status is `404`, unlike every other settings and channel error, which use `400`. The status can suggest a bad ID in the request path, but the fault lies in the setting, and that is what needs correcting.

## The environment is archived

`environment_archived` (`400`) has the message "settings.environment_id: the environment is archived". Replace the value with an active environment.

## A restricted runner pool is involved

`runner_pool_restricted` (`400`) covers moves in both directions, and it has a message for each:

```text
settings.environment_id: names a restricted runner pool, which an organization owner chooses in claude.ai
```

```text
settings.environment_id: this place runs on a restricted runner pool, which an organization owner changes in claude.ai
```

In these messages, "place" stands for a channel or workspace. Ask an organization owner to make the move in claude.ai. One more refusal has the same kind of remedy: when deleting a credential from a Claude Tag Bundle returns `403` `claude_tag_credentials_not_enabled`, the organization can't use the credential endpoints, and an owner deletes the credential in claude.ai.

## Other codes and message wording

When a response carries a code that isn't documented, handle it according to its HTTP status. Documented messages use braces for text that varies between responses.